The next-steps decision tree that closes the privilege-log-review skill, in the litigation-legal plugin of Anthropic's claude-for-legal repository, is a set of options from which the lawyer picks. It has five default branches: draft the X, escalate, get more facts, watch and wait, and something else. The skill calls these branches "a starting point, not a lock-in," and asks Claude to adapt them to the review just completed.